"Your own server certificate" is the Claude Enterprise MCP tunnel option that puts the most certificate work with you. You create the certificate authority (CA), and an Owner or Primary Owner adds it in claude.ai. The CA key remains in your own certificate system. You issue the server certificate for the tunnel stack's proxy, and checking and renewing it are your tasks as well.